Attaching a covered file on claude.ai is enough for its details to go to the organization's AI security server, because sending the message isn't the trigger. Members should hear this from their organization. The timing is a property of file checks, the Inference hooks feature in beta for Claude Enterprise that lets the server allow or deny uploads.